`accumulateManagedAgentsEvent` is an SDK helper that Anthropic's road trip planner quickstart uses in the browser to fold streaming previews, the partial events that a Claude Managed Agents session stream sends when `event_deltas` is requested. The call can be read in `src/lib/use-managed-agent-session.ts`. A second file, `src/lib/transcript.ts`, folds the session's event log into renderable turns and folds thread events into the rail and the chat.